**Q: Surely the cheaper Claude models have smaller context windows than Claude Mythos 5?**

They don't. Claude Opus 5.6, Claude Sonnet 5.6 and Claude Haiku 5.5 each have a 1M-token context and 128K max output, the same as Claude Mythos 5. Per million input / output tokens, Opus 5.6 costs $4 / $20, Sonnet 5.6 costs $2 / $10, and Haiku 5.5 starts from $0.10 / $0.50, against $10 / $50 for Mythos 5. Opus 5.6 and Sonnet 5.6 have always-on adaptive thinking and an October 2026 knowledge cutoff. Haiku 5.5 has adaptive thinking, without the always-on label, and a June 2026 cutoff. On the Claude API, all three default to `medium` effort, whereas Claude Mythos 5 defaults to `high`.